Analyzing raw transcripts and chaining together multiple tools are two ways of working that one Claude Marketplace product offers to replace. Its listing says that a user can instead put a question directly to Claude and get one synthesized response, with the latest meeting summaries, work conversations, documents and connected data sources used as context. The product described this way is Zoom Agentic Search.